**Text accepted, `tool_removal` refused, same position**

*Confusing result in the Claude Messages API: after an assistant turn that ended in a server tool result, my text system message went through, but a `tool_removal` block in that spot didn't. Bug?*

That is the expected behavior. An `assistant` turn that ends in a server tool result is a paused turn, and a `role: "system"` message directly after it may hold `text` blocks only. Neither `tool_addition` nor `tool_removal` blocks are accepted there. Those two blocks make up mid-conversation tool changes, a beta feature on select models that alters which tools the model can use between turns while keeping the cached prefix intact. Resume the paused turn first, then send your `tool_removal` in the next system message.